Claude Code v2.1.239 marks a change in how `.worktreeinclude`, the file listing gitignored files to copy into new git worktrees, handles patterns that start with `**/`. Before v2.1.239, Claude Code copied files out of a wholly gitignored directory for such a pattern only when the directory itself matched the pattern. Newer versions also copy when the first name after `**/` is one of the names in the directory's path.